**Blocking forks while leaving fork mode on in Claude Code**

There are two ways to keep Claude from starting forks, the subagents that inherit the whole conversation, in Claude Code. One disables fork mode entirely with `CLAUDE_CODE_FORK_SUBAGENT` set to `0`. The narrower one blocks just the forks through a permission setting, without turning fork mode off. For that option, open your settings and put the entry `"Agent(fork)"` under `permissions.deny`:

```json
{ "permissions": { "deny": ["Agent(fork)"] } }
```